Each time a novelist opens her manuscript-editing assistant, she re-explains her characters' names and her dislike of semicolons. The developer's stopgap is a notes table that gets pasted into the first message of every conversation.

Memory stores in Claude Managed Agents (beta) give an agent persistent memory across sessions. A store is attached to a session as a resource of type `memory_store`, and stores offer preconditions, versions and redaction. If tools run in a self-hosted sandbox on your own infrastructure, the SDK worker syncs a local copy of the store.

Mind the headers. The SDK sends `agent-memory-2026-07-22` on `client.beta.memory_stores.*` calls, and adding `managed-agents-2026-04-01` to such a request returns a 400. Attaching a store to a session is a session call, so it still uses `managed-agents-2026-04-01`.